Sometimes a single run in Claude Managed Agents needs a different model, system prompt or tool list than its agent was created with. Under the `managed-agents-2026-04-01` beta, the session itself can replace the agent's `model`, `system` or `tools` values, and the replacement reaches no further than that one session. The developer asks for this when starting the session, by giving its `agent` field the form named `agent_with_overrides`.